**We're short on time and have two revisions of the same print. Couldn't we send both and let the supplier sort out which applies?**

The `supplier-quote-request` skill in the Claude for Manufacturing plugin singles this out as "the one thing not to do." It grants that sending both revisions looks helpful, then gives two reasons against it. First, the bids that come back are not comparable. Second, it signals to the supplier that the plant's configuration control is unreliable, which the skill calls a bad thing for them to know while they are pricing you. Claude is instead instructed to stop, report both revisions with their sources and dates, and leave the question to its owner, which in the skill's sample report is document control.